A computer science student wants to trace which actions an automated assistant took during a run, what it passed to each one, and what came back. He opens the sample "Claude Code Report" in the claude-code-action test fixture `test/fixtures/sample-turns-expected-output.md` to learn the markers.

Every tool call sits under a "### 🔧" heading with the tool name in backticks, such as `Read`, `Edit` or `mcp__github__add_pull_request_review_comment`. Its parameters follow as a JSON code block:

````markdown
### 🔧 `Read`

**Parameters:**
```json
{
  "file_path": "/path/to/sample/file.py"
}
```
````

The fixture displays results in two ways. The multi-line output of `Read` appears in a code block under "**Result:**", while one-line results come inline after an arrow:

```markdown
**→** Successfully posted review comment to PR #123

*Token usage: 225 input, 80 output*
```

That italic token usage line ends each turn. The paths and numbers in the fixture are made-up sample data.